Three situations complicate the arithmetic of a timesheet: a pay rate that changes mid-week, a day worked on more than one job, and a shift that runs past midnight. When Claude prepares payroll with Anthropic's small-business plugin, the payroll-prep skill points it to one file for these calculation edges, and to that same file for the complete check of timesheet anomalies. The file is `reference/anomaly_rules.md`.